TaskCreate, TaskGet, TaskUpdate, TaskList and TodoWrite are Claude Code's todo and task-tracking tools. In version 2.1.233 (August 14, 2026) they became unavailable on Opus 4.8, Sonnet 5, Fable 5, Mythos 5 and newer models. The following setting brings the five tools back on those models:

```
CLAUDE_CODE_ENABLE_TODO_TOOLS=1
```